A primary workspace in which business users consume other software through agents, instead of switching from one interface to another, is what Andrew Lee named the “Cloud Agent OS.” It was the long-term vision for Tasklet, the company Lee leads as CEO. Closer in, Tasklet planned shared agents, team workspaces and computer use that is faster and cheaper, on the bet that each Anthropic model improvement would improve the product with no rewrite needed.